Twenty-four tools, spread over eight kinds of object, make up the tool list of one Claude Marketplace plugin for notes. The objects are blocks, Markdown, collections, collection schemas, collection items, tasks, documents and folders, and each tool name pairs one of them with an action, as in `documents_create` or `tasks_delete`. The plugin that offers this set to Claude is Craft.